**Q: When the healthcare plugin's fraud-detection skill proposes a "deterministic detector", what form does that take, and which patterns qualify?**

In the fraud-detection skill of Anthropic's anthropics/healthcare repository, a deterministic detector proposal is a JavaScript stub named in the pattern `scripts/dNN-*.js`, the same naming the existing detector scripts use. This form is chosen when the pattern amounts to a SQL join plus a threshold against a reference table that can be cited. Before such a proposal is considered worth review, it has to get through a false-positive gate, which runs the candidate's predicate against the clean claims in the corpus. Patterns that need judgment take the skill's other proposal form, the adjudicate-time check.